**For a quick prompt-size estimate in a browser tool, I was going to pull in `gpt-tokenizer`. The prompts go to Claude. Good enough?**

It isn't. An estimate from `gpt-tokenizer`, `tiktoken` or any similar tokenizer is wrong for Claude, whether you reach for it from JavaScript or from Python. To give a sense of the gap, `tiktoken`, which is OpenAI's tokenizer, undercounts Claude tokens by roughly 15-20% on typical text and by much more on code or non-English input.

Accurate numbers come from the Claude API's `count_tokens` endpoint. In the Anthropic TypeScript SDK the call is `await client.messages.countTokens({model, messages})`, and the count is in `.input_tokens` on the result. Set `model` to the same model ID that will handle the real request, since Claude token counts are model-specific.